Two puzzles came up for a team running a help-desk bot. Saving a new agent returned `fast speed not supported for model`, while an older agent with the same speed option raised no error at all after last week's backend change.

Both have one cause. In self-hosted Claude Managed Agents, an agent requests fast mode with `speed` set to `"fast"` (`Speed` in C# and Go), and the server must accept fast mode for that model. When it doesn't, saving the agent fails with that message. When the server stops accepting fast mode later, for instance after a switch of inference provider, existing agents run at standard speed with no error.

A move from `anthropic` to `bedrock` fits this pattern, as fast mode is off by default there. The team can leave `speed` out, or, if `bedrock` serves fast mode for the model, set `fast_supported` to `true` in that model's entry.